**How do I tell which Claude Code version I have, and whether it includes a feature I read about?**

Run this in your terminal:

```
claude --version
```

The command prints the version of Claude Code installed on your machine. Compare that number with the Claude Code changelog at https://code.claude.com/docs/en/changelog, which lists new features, improvements and bug fixes by version. For example, the entry for 2.1.361, dated January 6, 2027, lists what that release added and changed. If the feature you read about appears under a version newer than the one your terminal printed, your installed copy predates it. The changelog page is generated from the CHANGELOG.md on GitHub, and longer releases are grouped by type of change, with long lists of improvements and bug fixes collapsed.